**Q: Total beginner here. If I start the Claude Academy course on Model Context Protocol, what do I see first? Does it throw me straight into building a server?**

No, the server lessons come second. The Claude Academy course "Introduction to Model Context Protocol" opens with a part called Introduction, and that part holds two lessons. The first is "Introducing MCP" and the second is "MCP clients". MCP is short for Model Context Protocol. Only after those two lessons does the outline reach the part named "Hands-on with MCP servers". So your first two stops are "Introducing MCP" followed by "MCP clients", and the hands-on server material begins after them.